**A turn on my Go SDK message thread stopped early. How do I pick it back up by hand?**

Call `Send` with no messages. In the Anthropic Go SDK, this resumes a turn that stopped early, provided the `resumption-2026-10-08` beta is in use and `Resumption` is enabled. Message threads, which keep the conversation on the server, are themselves a beta feature.

```go
resumed, err := thread.Send(ctx, anthropic.BetaMessageThreadSendParams{})
```

Tool runners work differently. If a runner from `thread.NewToolRunner` stopped at such a turn, create a new runner to continue. Be aware that a runner that resumes a turn also runs that turn's earlier tool calls, including ones a previous runner stopped at with `break`.